**I'm new to Claude and just got a message saying my output was blocked by some content filtering policy. I looked for help and found nothing. Is this even a documented error?**

It is documented. The exact wording of the error is "Output blocked by content filtering policy", and it is one that people using Anthropic's products can receive. The explanation of why it occurs sits in the "Privacy and legal" collection of the Claude Help Center at support.claude.com. Look there for the article titled "Why am I receiving an 'Output blocked by content filtering policy' error?". That title appears twice in the collection's list of articles.